**`ui.close` and other mods API calls in tests**

`ui.close` is a mods API call, meaning a call that a Claude Code mod makes from its hooks. A mod test run with `claude plugin test` cannot fire `ui.close`, or any other mods API call, directly. The test's `$` fires events instead, so the test must get the mod to make the call. For `ui.close`, one way is to press the button that closes the pane.